# Decision guide: steering a running agent on Amazon Bedrock

A client of a Claude Managed Agents session on Amazon Bedrock can do more than send user messages. The beta Send Events endpoint (POST `/anthropic/v1/sessions/{session_id}/events`) accepts several other events, and each one that is successfully sent is returned in the response's `data` array under its own type name.

**The person wants the agent to stop and wait.** Send `user.interrupt`. It returns as a `BetaManagedAgentsBedrockUserInterruptEvent`, the event that pauses agent execution and puts the user back in control. A request made only of interrupts does not try to start the session's sandbox.

**A tool execution is pending and needs a yes or no.** Send a tool confirmation. The response lists it as a `BetaManagedAgentsBedrockUserToolConfirmationEvent`, which either approves or denies that pending execution.

**A custom tool has run and its output must reach the agent.** Send `user.custom_tool_result`, with `custom_tool_use_id` set to the id of the matching `agent.custom_tool_use` event. It comes back as a `BetaManagedAgentsBedrockUserCustomToolResultEvent`. The test that separates this case from the previous one is whether the client is giving permission or delivering a result.

**The application needs to add privileged context partway through.** Send a system message. Its returned form, `BetaManagedAgentsBedrockSystemMessageEvent`, carries system-role content that joins the session as an appended `role: "system"` turn, leaving the top-level system prompt in place. Three limits apply: only models that accept mid-conversation system messages support it, a request may hold at most one, and it must be the final event, directly after the `user.message`, `user.tool_result` or `user.custom_tool_result` that it accompanies.